**`resources/list` and `resources/templates/list` in MCP**

The Model Context Protocol (MCP) has a separate discovery method for each kind of resource. `resources/list` lists the available direct resources, which are fixed URIs pointing to specific data, and it returns an array of resource descriptors. `resources/templates/list` discovers resource templates, which are parameterized URIs such as `travel://activities/{city}/{category}`, and it returns an array of resource template definitions.